**Q: I thought a new local Code session in Claude Desktop just stops when it can't create its worktree. Today I got a notice instead, and Claude changed files in my real project folder. Is that expected?**

Yes. The behavior you remember changed in Claude Desktop v18.19841.1 (2026-12-01). When the folder for a new local session's worktree (its separate working copy) can't be set up, a session that you start usually begins in the project folder instead of stopping, and a notice tells you so.

Pay attention to that notice, because Claude then edits your files directly, on whatever branch the folder currently has. You can change the Worktree location in Settings.